Read-only account tokens and user tokens are two of the PagerDuty token types described in the API reference of the `pagerduty-api` skill in Anthropic's claude-tag-plugins repository. A read-only account token cannot mutate anything. A user token inherits the role of its user, which means that a token belonging to a Limited User can only see what that user's teams own.